An engineer's productivity app connects to many remote servers, each with its own login service. He wants to be sure a sign-in response came from the service he sent the user to, so he wrote a comparison that lowercases both addresses and trims trailing slashes.

Model Context Protocol (MCP) authorization for HTTP-based transports requires this check, but not the tidying. The MCP client must:

1. Record the `issuer` from the validated authorization server metadata before opening the browser.
2. Validate the `iss` value in the redirect against that issuer before exchanging the code, without normalizing either value.
3. Reject a response that leaves out `iss` if the authorization server advertises support for it.

Authorization servers return `iss` when they support RFC 9207, and their metadata can include `"authorization_response_iss_parameter_supported": true`. He should remove the lowercasing and trimming and compare the values as they are.